**Q: I assumed every archetype in launch-your-agent is a single agent working alone. Is that so?**

No. One of the seven archetypes in the examples bank of Anthropic's launch-your-agent skill is "Specialist team," a multiagent shape for Claude Managed Agents. A coordinator delegates to a small roster of scoped specialists (research / review / write) that work in parallel.

The archetype comes from the `CMA_coordinate_specialist_team` cookbook, which teaches a multiagent coordinator with three scoped specialists. That description is the v0, the version to build today. For growing it further, the bank lists two next directions: choosing models and tools per specialist, and adding an escalation tier on Opus.